**Q: I already use Claude Code every day for edits and quick fixes. Did Code with Claude in San Francisco have anything for people past the starter stage, or was it all intro material?**

There is a session aimed past the starter stage. The Code with Claude San Francisco session titled "Beyond the basics with Claude Code" is described as covering the mechanics that separate basic Claude Code use from real leverage. Its description names four of them: doing CLAUDE.md well, wiring tools in with MCP, packaging a team's knowledge as skills, and using auto mode safely. Note the qualifiers in that list, since the listing speaks of CLAUDE.md "done well" and of using auto mode "safely," rather than simply turning either one on.